**As litigation support, I care about two things early in any dispute: keeping the evidence and protecting confidentiality. How does the legal plugin's incident brief deal with those?**

The `/brief` skill in Anthropic's legal plugin gives Claude an instruction on each when it prepares an incident brief. On evidence, Claude is to flag any litigation hold or preservation obligations immediately. On confidentiality, it is to note privilege considerations and mark the brief as attorney-client privileged / work product if appropriate. The marking is therefore conditional and not required on every brief.

Both topics have a place in the template: the "Immediate Legal Considerations" section covers preservation obligations and privilege concerns, along with regulatory notification requirements.